Going stale does not cause a stored item to be erased. Outdated or historical entries come out of CLAUDE.md, the hot cache that Claude checks first, but they stay in the `memory/` directory, where the full knowledge base is held. This remove-from-one, keep-in-the-other rule is laid down by the memory-management skill of the productivity plugin that Anthropic publishes in anthropics/knowledge-work-plugins.